Version number alone does not predict the shape of a Claude system card link. Claude Opus 5.5 is documented at https://www.anthropic.com/claude-opus-5-5-system-card, with the card name right after the host. The links for Claude Haiku 5.5 and Claude Sonnet 5.5 place an extra segment before the card name, and so do the shared cards for Claude Fable 5.2 and Mythos 5.2 and for Claude Opus 5.6 and Sonnet 5.6. In those four URLs the extra segment is `/document/`.